**Q: Is there any way to keep an enforcement action against one of my platform's customers from landing on my whole Claude API organization?**

The feature you want is user profiles. A user profile represents one end customer, meaning a customer who uses Claude through your product or platform. Profiles let Anthropic separate that customer's Claude API traffic from two things: your own company's usage and the traffic of your other end customers. With the traffic separated, a restriction or a ban can apply to a single user profile instead of your whole organization. For this to work, create a profile for each end customer and include its ID on every request you send for that customer.